`upstream connection failed` in a Claude Enterprise MCP tunnel's proxy log, like `DNS lookup failed`, calls for checks made from the proxy's own pod or container. Verify the route's host and port, DNS, and any firewall or network policy. Helm installs have one more condition: with the chart's egress policy on, the MCP server must also be listed in the top-level value `networkPolicy.egress.mcpServers`. For research preview tunnels, use these steps only on release 3.0.0 or later.